**Support ticket: "Claude waits forever after our video export finishes"**

*Setup:* async tools on the Claude Messages API. The app answers a slow `export_video` call at once with a `tool_result` whose `status` is `"running"` (the first running result) and sends the outcome later. Claude can call the wait tool, `wait`, when it has nothing else to do.

**Customer:** Claude answered our first running result with an empty response, so we left it out of `messages`. Then the export finished. We appended the outcome to the existing block:

```json
{ "type": "tool_result", "tool_use_id": "toolu_07", "content": "Export 88 is still running. Export 88: done, 412 MB" }
```

The API accepted it, but Claude called `wait` and never told the user.

**Support:** You chose the right message. Once a response is dropped, whether it was empty or `max_tokens` cut it off partway through a tool call, your latest `user` message is the end of `messages` again, and new results belong in it. That message holds one result per call, so you add a block only when the call has none there. An existing block is either replaced or kept.

The trouble is the leftover sentence. One block with both texts is valid for a final result, yet "still running" in a first running result's block can lead Claude to wait instead of reporting. Send the final result alone and keep the export's number:

```json
{ "type": "tool_result", "tool_use_id": "toolu_07", "content": "Export 88: done, 412 MB" }
```

**Customer:** What if the block had been a later progress update, such as "60% encoded so far"?

**Support:** Then combine both outputs in one block with the new result's `status`. "So far" can remain, because the API tells Claude a late result's `status`. Leave the message's other blocks unchanged.